Mei, a front-end developer, wants Claude Code to build an interactive page comparing settings layouts. Her repository already defines the product's colors and fonts, and she wonders whether the page will ignore them and arrive in some unrelated style.

The feature she's using is a Claude Code artifact, a live web page published from her session to a private URL on claude.ai (Pro, Max, Ultra, Team, and Enterprise plans). When Claude builds an artifact, it first looks for an existing design system in the project. Only after that check does it choose its own palette, typography, and layout.

So Mei's existing values can shape the page, as long as they're recorded somewhere Claude can find them, such as the project's CLAUDE.md or a theme file in the repository.